**New to single-cell ATAC here, and I'd love one function that goes from my raw peak matrix to clusters. Does the scvi-tools skill in Anthropic's bio-research plugin have anything like that?**

It does. The skill's reference for PeakVI, a deep generative model for scATAC-seq data, defines `analyze_scatac(adata, batch_key=None, n_top_peaks=50000, n_latent=20, resolution=0.5)`. You pass a raw peak-cell matrix as an AnnData object. `batch_key` optionally names the batch column, `n_top_peaks` sets how many top peaks to use, `n_latent` is the number of latent dimensions, and `resolution` is the Leiden clustering resolution. Two things come back as a tuple: the processed AnnData and the trained PeakVI model.

```python
adata, model = analyze_scatac(
    adata,
    batch_key="sample",
    n_top_peaks=50000
)
```